Two engineers on a customer-support bot for a bicycle retailer disagree about a cheaper configuration in which Claude thinks less. One opened five transcripts from a single eval run, found them fine, and wants to ship. The other found one wrong answer about a frame size and wants to reject the change.

Neither reading settles a cut to Claude's effort level. At lowered effort, failures move between runs, since shallower thinking fails wherever the margin is thin. A case that passed today may fail on the next run, and the reverse also happens. In an eval-driven cost-reduction search, the decision needs aggregate non-inferiority over multiple runs, meaning that overall quality at the lower effort is shown to be no worse than at the current setting. Per-case reads are never the basis.

The engineers run the full eval several times and decide from the aggregate comparison of the two effort levels.